Exporting memory from Claude is done by copying and pasting. In the new memory experience, view your memory through "Manage" next to **Your memory** in **Settings > Your Claude** (or **Settings > Memory** in the older Settings layout), or ask Claude in a chat to write it out verbatim. Copy that text and paste it into a local file on your computer. The file can serve as a backup or be brought to another AI service.